One script at a commercial print shop has to look up the company's proofing add-on, see what Claude currently loads for the prepress team in Slack, and update that list. The developer is deciding what to request from the administrator.

The script manages the plugins of a Claude Tag Bundle, which gives Claude tools in attached Slack channels and workspaces. It needs an Enterprise Admin API key in `ANTHROPIC_API_KEY`, carrying three scopes:

- `read:plugins` finds the organization's plugin IDs.
- `read:claude_tag` reads the Bundle's plugins.
- `write:claude_tag` changes them.

She also needs the Bundle's ID, which begins with `capp_`, and the Claude Tag API prerequisites must be met. Since `write:claude_tag` is enough by itself to add a plugin, and so to add code to sessions, few people should hold such a key. The API is a beta for Claude Enterprise organizations only.